Data meant for the LLM provider can ride along with an MCP (Model Context Protocol) sampling request, in which a server has the client generate model output. It takes the form of a JSON object, and its format depends on the particular provider. The field that carries this pass-through object is `metadata`, an optional member of `CreateMessageRequestParams` in `sampling/createMessage`. A server may omit it. Protocol version 2026-07-28 defines the field and deprecates sampling under SEP-2577.